The cold-start-interview skill of the legal-clinic plugin, published in Anthropic's claude-for-legal GitHub repository, has Claude show a preamble of 3-4 short lines before the setup interview starts. Its first line reads: "`legal-clinic` is for supervising attorneys setting up a law school clinic and onboarding students." For anyone working in a different area, the preamble names another command to run instead:

```
/legal-builder-hub:related-skills-surfacer
```